A security reviewer may ask who manages the infrastructure that runs inference for Claude on the `bedrock-mantle` endpoint and whether the model's developer can get into it. AWS manages it, and people at Anthropic cannot access it. A team can thus place a sensitive application completely within the AWS security boundary and still write requests in the Messages API shape known from the Claude API. The term for this property of Claude in Amazon Bedrock is zero operator access.